Before a customer is asked anything about a quote request, the plant needs to know whether it can build the part. Five kinds of known constraint are compared with the request: materials, processes, size envelope, demonstrated tolerance capability and the certifications the plant holds. For this check, the size envelope and tolerances taken from the customer's drawing count as stated, and they keep their source. This manufacturability check is Step 4 of the customer-inquiry-intake skill in the Claude for Manufacturing plugin.